**If three stale thinking blocks slip through to Claude Fable 5.1 in one request, do I get a single warning or something per block?**

You get three entries. When you send the beta header `thinking-binding-controls-2026-08-01` and leave `prefix_mismatch_behavior` unset, every thinking block that failed the prefix check yet reached Claude has its own item in the response's `input_transformations` array. The prefix check compares `system`, `tools`, and earlier messages with what preceded the block originally. A single entry looks like this:

```json
{
  "type": "thinking_mismatch_allowed",
  "path": "messages.1.content.0",
  "reason": "prefix_binding_mismatch"
}
```

These entries show up in the no-error case. Claude Fable 5.1 can also reject such a request with a 400 error, so your code should handle that outcome too.